Tomasz maintains the developer tools for his department and is about to update Claude Code on everyone's machine. Several engineers watch their legacy migrations through a live display beside the chat, and he asks whether an update could affect it and how its tests are run.

That display is the live progress pane of the code-modernization plugin, built on Claude Code's early-access function hooks. The plugin's hooks README says the pane has been run on Claude Code 2.1.280, and it warns that the hooks are written against a feature that may change between releases. Tomasz should therefore not assume another release behaves the same way. The pane's tests run on the engine's own test kit, with this command:

```sh
claude plugin test .
```